A knitting-pattern assistant's test runner prints a small warning whenever the model name that comes back differs from the one it sent, then scores the answer anyway. Nobody reads the warnings.

In an eval of a Claude API app, that situation calls for a loud failure of the attempt. When `model` in the response differs from the requested model, the score belongs to some other model and measures nothing. The attempt goes to the `errors.jsonl` sidecar file as a served-model mismatch and stays out of `results.jsonl`. There is one exception: documented alias-to-snapshot resolution, in which an alias resolves to its specific snapshot, is an acceptable difference.

Silent substitution, from a provider fallback or a capacity reroute, may not surface anywhere else. Where the provider exposes usage or billing records, the developer should also cross-check the aggregate against them once.